A thorough `autoMode.environment` gives Claude Code's auto mode classifier a broad description of the organization. It includes the company name and primary use, such as software development, infrastructure automation, or data engineering. It lists every GitHub, GitLab, or Bitbucket org that developers push to, the bucket names or prefixes Claude should read from and write to, and internal hostnames like `*.internal.example.com`. Key internal services cover CI, artifact registries, internal package indexes, and incident tooling. Additional context covers regulated-industry constraints, multi-tenant infrastructure, or compliance requirements that affect what the classifier should treat as risky.